**Can I delete a Claude Managed Agents environment whenever I like, or is there a catch? PHP SDK.**

There is one condition: an environment can be deleted only if no sessions reference it. When that holds, the Claude PHP SDK call takes just the environment ID.

```php
$client->beta->environments->delete($environment->id);
```

A session points at its environment through the `environmentID` it was created with. While any session references the environment, deletion isn't available. If sessions do reference it and you want them to carry on, archive the environment with `$client->beta->environments->archive($environment->id)`, which makes it read-only while existing sessions continue.